**Question:** We already built the Claude add-in manifest for Excel, Word and PowerPoint, and now people want Outlook too. I assume I always have to supply our own Graph client ID for that one, correct?

**Answer:** Not always. The claude-for-msft-365-install plugin generates the Outlook manifest separately, using the `outlook` host argument and the same provider keys you passed for the `office` manifest:

```bash
node "${CLAUDE_PLUGIN_ROOT}/scripts/build-manifest.mjs" outlook manifest-outlook.xml \
  <same provider keys as above> \
  graph_client_id=<value>   # only if NOT using Anthropic's app via the consent URL
```

The `graph_client_id` key holds the client ID of your own Entra app for Microsoft Graph access. Add it only if your organization is not using Anthropic's app via the admin consent URL. If you are using Anthropic's app that way, leave the key out.